**Q: We only use Claude Console, with no Team or Enterprise plan. I can't find any identity settings for SSO. Where do I switch them on?**

They aren't available yet, because your organization lacks a parent organization, the entity that stores single sign-on (SSO) settings. Claude Console organizations don't get one automatically. When a company has a Console organization and no Team or Enterprise plan, the route is to contact Anthropic's Sales team and request a parent organization for the Console account. After Anthropic creates it, the Identity settings page shows up in Claude Console, and you can go ahead with SSO setup from there.